`OTEL_METRICS_EXPORTER`, `OTEL_LOGS_EXPORTER`, `OTEL_EXPORTER_OTLP_ENDPOINT`, `OTEL_EXPORTER_OTLP_PROTOCOL`, `OTEL_EXPORTER_OTLP_HEADERS`, `OTEL_METRIC_EXPORT_INTERVAL`, and `OTEL_RESOURCE_ATTRIBUTES` are standard OpenTelemetry exporter variables, and Claude Code supports all of them along with their signal-specific variants. Those that turn on export or choose its destination belong in the shell, user settings, or managed settings, because Claude Code ignores them in project and local settings apart from off values.